A parser written by data engineer Ivan crashes on some Cowork records from the Claude API's compliance activities feed (`GET /v1/compliance/activities`). He assumed that every on/off event comes with an old and a new value, because the first ones he tested did.

Only some do. The Cowork Agent activities, `org_cowork_agent_enabled` and `org_cowork_agent_disabled`, have optional `previous_value` and `current_value` fields. The activities for Cowork's "Act without asking" mode, "Auto" mode and browser pane do not. The `_enabled` and `_disabled` types of `org_cowork_act_without_asking_mode`, `org_cowork_auto_mode` and `org_cowork_browser_pane` carry only `type`, `actor`, `id`, `created_at`, `organization_id` and `organization_uuid`. For these six types, Ivan should read the new state from the `type` itself: `org_cowork_auto_mode_disabled`, for example, means that "Auto" mode was turned off for the organization.